**Timeline: fourteen idle minutes on Claude Fable 5.2**

An editor asks a Claude Fable 5.2 assistant for a revision, then reads it for a while. The application uses the 5-minute prompt cache and holds it open with keep-alive requests: copies of the previous request, headers included, with `max_tokens` set to 0, `stream` dropped and the prefix untouched.

- **10:00:00.** The editor's request starts, and the cache's 5-minute lifetime starts with it.
- **10:01:30.** The response ends. This moment does not set the schedule, since the lifetime is counted from the request's start.
- **10:04:00.** The first keep-alive request has gone out by now, within 4 minutes of that start. It returns no text and costs little more than a cache read.
- **10:08:00 and 10:12:00.** Two more follow at 4-minute intervals.
- **10:14:00.** The editor's next turn arrives and reads the cache. Had the session ended, the pings would have stopped there instead.

Suppose the scheduler had stalled until 10:07:00. The entry would already have expired, and no keep-alive request brings it back. Whichever request comes next writes the entire prefix again at the cache write price: 1.25x the input price for the 5-minute duration, or 2x after a miss on the 1-hour duration.

Pauses of this length favor the warmed 5-minute cache on Claude Fable 5.1 and Claude Fable 5.2. Anthropic measured keep-alive requests on Fable 5.2 at about 4.5% to 19% below the 1-hour cache, both with 10% of turns paused and with a 6-minute pause before every turn. If pauses drift toward an hour and few go past it, the 1-hour duration is the better setting for these two models. On Fable 5.2 it won only with a 45-minute pause before every turn, by about $0.12 USD on a session of 5 bug reports.